**My schema marks `a` and `b` as required numbers, so `betaTool()` rejects bad input before `run` executes, right?**

It doesn't. With `betaTool()` in the Anthropic TypeScript SDK, the input Claude generates is not validated at runtime, so any validation you need belongs inside `run`. The helper, used with the beta tool runner, comes from `@anthropic-ai/sdk/helpers/beta/json-schema` and takes `name`, `description`, a JSON Schema `inputSchema` and a `run` function.

```typescript
import { betaTool } from "@anthropic-ai/sdk/helpers/beta/json-schema";

const calculateSumTool = betaTool({
  name: "calculate_sum",
  description: "Add two numbers together",
  inputSchema: {
    type: "object",
    properties: {
      a: { type: "number", description: "First number" },
      b: { type: "number", description: "Second number" }
    },
    required: ["a", "b"]
  },
  run: async (input) => {
    // validate input here if needed
    return String(input.a + input.b);
  }
});
```

For Zod validation, use `betaZodTool()` (Zod 3.25.0 or higher).